Searching a company's knowledge and interacting with it from Claude is the stated purpose of one entry in the Claude marketplace. That entry is Guru, found at claude.com/marketplace/plugins/guru. A person who wants this capability uses the "Add to Claude" link on the Guru page, which opens in a new tab.